Three values go into the simplest request body that Anthropic shows for calling Claude with cURL: a model name, a token figure and the user's question. The name `claude-opus-5-6` belongs in `model`, and the number 16000 belongs in `max_tokens`. The question is an ordinary string under `content`, inside one user object in the `messages` array. Passed to the Claude Messages API through `-d`, the body reads:

```bash
-d '{"model":"claude-opus-5-6","max_tokens":16000,"messages":[{"role":"user","content":"What is the capital of France?"}]}'
```